Two developers at a bike-rental company, Amara and Josef, each scanned the same commit for vulnerabilities. Both reports were brief, and the lists didn't match. Josef suspects that one of them made a mistake.

Both observations are expected with the Claude Security plugin for Claude Code. A finding appears in the report only after independent verifier agents have analyzed it, and that step keeps reports short and worth reading. The mismatch comes from the scans being nondeterministic: two scans of the same code can surface different findings.

Differing lists therefore don't show that either developer did something wrong. Because another run can surface something that an earlier one didn't, the team should run scans regularly, starting each with `/claude-security` at the Claude Code prompt.